**Claude Mythos 5.2 reads what Claude Mythos 5 reasoned**

Claude Mythos 5.2, available to organizations verified through Anthropic's verification programs, understands the thinking blocks generated by Claude Mythos 5. A conversation in progress can therefore switch models and retain the reasoning from its earlier turns:

```python
model = "claude-mythos-5"  # Before
model = "claude-mythos-5-2"  # After
```

This compatibility runs forward only. Claude Mythos 5 can't read blocks from Claude Mythos 5.2, and the API drops them if the conversation moves back.